**Columns for a table of Security posture controls**

*I'm loading Compliance API Security posture controls into a database. What fields does each one have, and which tells me pass or fail?*

Each `controls[]` entry has nine fields: `id`, `display_name`, `section`, `setting_name`, `status`, `rating`, `current_value`, `desired_state`, and `attestation`.

The result is in `rating`. The `status` field gives the reason for that result, and `rating` follows from it. Store both, because the same rating can come from different reasons. In this abridged entry, the automatic check fails but an accepted risk is in effect, so the rating is `passed`:

```json
{
  "id": "directory_sync_enabled",
  "status": "failed_check_accepted_risk",
  "rating": "passed",
  "current_value": "Off",
  "desired_state": "On"
}
```

A rating isn't always pass or fail: `descriptive` and `not_attested` also occur.